**Worked example: verifying an eligibility list file on Google Cloud (Anthropic managed)**

A platform that Anthropic has approved for the beta List Eligibility Lists endpoint holds a downloaded copy of the list whose policy attestation key is `efs_edc_20261119`. It reaches Claude through Google Cloud (Anthropic managed) and wants to check the copy against the newest version.

The request goes to `claude.googleapis.com` under the platform's project, with an access token printed by gcloud. Versions are returned newest first, so `limit=1` selects the latest:

```bash
curl -G https://claude.googleapis.com/v1/projects/$ANTHROPIC_GOOGLE_CLOUD_PROJECT/locations/global/claudeOrganization/invoke/v1/user_profiles/eligibility_lists \
    -H 'anthropic-version: 2026-10-21' \
    -H 'anthropic-beta: platform-efs-attestation-2026-11-05' \
    -H "Authorization: Bearer $(gcloud auth application-default print-access-token)" \
    -d 'policy=efs_edc_20261119' \
    -d 'limit=1'
```

The version in `data` includes a `file` object of type `BetaEligibilityListFile`:

```json
"file": {
  "sha256": "9f86d081884c7d659a2feaa0c55ad015a3bf4f1b2b0b822cd15d6c15b0f00a08",
  "size_bytes": 5641440
}
```

Two comparisons follow. The local copy should be 5641440 bytes long, because `size_bytes` is the file's length in bytes. The SHA-256 computed over the local file's bytes should equal `sha256`, which is expressed as 64 hexadecimal characters in lowercase. If the hashing tool prints uppercase letters, lowercase them before comparing strings.

The request can fail instead of returning versions. With HTTP status 503, the value at `error.details.error_code` in the response body may be `authorization_check_unavailable`, the error code listed for this endpoint. The general HTTP errors that apply to every method are possible as well. In either case there is no `file` object to compare, and the copy remains unchecked.